You don't need to install the same bundle of skills and connectors separately for web chat, the desktop app, mobile and Cowork. Adding a Claude plugin once saves it to your account, tied to your current organization. Chat conversations on all three platforms then get its skills, commands and connectors (local connectors excepted). Cowork picks up those components plus the plugin's agents, and it does so when you next begin a task.